**Can I add tools mid-conversation without losing my cache?**

*My agent on the Claude API has far too many tools to load up front. But editing the tool definitions wipes the entire prompt cache, so loading on demand seems impossible. Is there a way around that?*

Use the tool search tool. Modifying tool definitions does invalidate the tools, system and messages caches, but discovery through tool search works differently. Tools deferred with `defer_loading` stay out of the system-prompt prefix. When Claude finds one through tool search, its definition is appended inline to the conversation history as a `tool_reference` block. Because the prefix never changes, the prefix cache is preserved. Start with a small cached set of always-loaded tools, let Claude discover the rest as needed, and you keep the same cache hit on every turn.